Anthropic's Enterprise AI Transformation Guide lists what a post-mortem of an AI pilot should examine. On the technical side, it should probe system reliability, integration snags, data quality surprises, and infrastructure needs that only became apparent under real-world conditions. On user adoption, which the guide says requires detective work, it should ask why some teams embraced the technology while others quietly resisted, and what practical barriers emerged.